Every citation from Anthropic's product-legal plugin is flagged as unverified until a research tool is connected, after which citations are checked against a current database. Claude Code users grant authorization when a skill prompts them, while Cowork users go to Settings → Connectors. The recommended time to do this is ahead of the first launch review, and the reminder is the research connector prompt in the plugin's cold-start-interview skill.